**Looping until success or an error**

Calling a tool, looking at the result and then calling another tool is how some agents get through complex work. The cycle ends in one of two ways: the task's success criteria are met, or an error occurs. Heavy tool use in this kind of loop is a characteristic that Computer Use has in common with Claude Code.